Logging out of the Claude Office add-in deletes three kinds of data: saved Claude for Outlook conversations, the writing style, and what Claude has learned about the user's writing. The deletion covers every account that has used Claude on the device, not only the one signed in. It happens whether the user logs out in Outlook or in another Office app that shares Outlook's storage. The add-in asks for confirmation before it proceeds, and the deleted data can't be recovered.